EFS (Enterprise Frontier Safeguards) carries a special rule for a company with two things at once: a Business Associate Agreement (BAA) with Anthropic and Legacy Zero Data Retention (ZDR). That company uses EFS in a new organization. It also must not confirm that its current organization is free of protected health information (PHI), whether in the Verification Portal or through its Anthropic account team. The rule applies when preparing to offer EFS to Claude customers, which is in beta.